**Questions a Go developer asks in the first week with Claude Managed Agents**

These answers use the Anthropic Go SDK, which exposes Managed Agents under `client.Beta`. An *agent* is the stored configuration (model, system prompt, tools), and a *session* is started from an agent that already exists.

*Can I edit an agent in place?*
No. A given version of the agent object never changes. When `client.Beta.Agents.Update` is called with something that differs, the platform produces another version rather than rewriting the one you had.

*I am finished with an agent. What is the call?*
Archive it by ID. The empty parameters struct is part of the call:

```go
_, err = client.Beta.Agents.Archive(ctx, agent.ID, anthropic.BetaAgentArchiveParams{})
if err != nil {
    panic(err)
}
```

*How do I talk to a session?*
Pass events to `client.Beta.Sessions.Events.Send(ctx, session.ID, anthropic.BetaSessionEventSendParams{Events: ...})`. The value for `Events` has the type `[]anthropic.BetaManagedAgentsEventParamsUnion`.

*Should I send first or listen first?*
Listen first. A session's event stream, delivered as server-sent events (SSE), carries only what occurs once the stream is open. It does not replay earlier activity. The habit of opening it before the user message goes out is called stream-first:

```go
stream := client.Beta.Sessions.Events.StreamEvents(ctx, session.ID, anthropic.BetaSessionEventStreamParams{})
defer stream.Close()
// now call client.Beta.Sessions.Events.Send with the user message
```

*Do I create a fresh agent for each request?*
No. Agents persist, so create one during setup, store its ID, and supply that ID to each new session.